A researcher who wants answers from complex experimental data can ask for them in ordinary sentences, much like asking a labmate what two studies found and how they differ. This works when Claude has a direct connection to the research platform where the data lives. Benchling is one such platform, and the Benchling connector is what links a Benchling workspace to Claude so that these conversational questions reach the experimental records.